**New workspace, existing encryption key**

*Q: We set up a customer-managed key last quarter. Today I created another workspace on Claude Platform. It inherits the key from the organization, right?*

It doesn't. A customer-managed key, meaning the key you hold in your own key management service, is attached workspace by workspace, so the new one needs its own attachment if it's going to use the key. An Organization Admin does this:

1. Open the Data retention page in the Claude Console (https://platform.claude.com/data-controls/retention) and pick the new workspace at the top.
2. Under **Encryption key**, select the key and save.

Finish this before the workspace serves traffic, because the key can take up to a day to take effect afterward. If the workspace will use customer-owned storage, connect a storage destination first. The attachment is permanent.